Teardown is the step a self-hosted Claude Managed Agents worker (beta) must run for a memory store's working copy to disappear. When the worker finishes with a session, it deletes the copy under `/mnt/memory/`; when it exits without running teardown, the copy stays on disk. Removing such leftovers is your job, as are setting permissions on that path and isolating sessions that share a filesystem.